A task timeout and the elapsed time shown to the model are the two limits on seconds for a Claude task. The timeout is the stop: application code enforces it from outside, and the model has no view of it. Showing the elapsed time is the signal: the model sees how long the task has run and can pace itself, though nothing forces it to finish.